**As far as I know, the only thing a Managed Agents deployment can send to a brand-new session is a user message. Is that the whole story?**

It isn't. A deployment's initial event, meaning an event sent to a session immediately after the session is created, supports three kinds: `user.message`, `user.define_outcome` and `system.message`. Claude's beta Deployments API models it as `BetaManagedAgentsDeploymentInitialEvent`, and the matching params type is `BetaManagedAgentsDeploymentInitialEventParams`, a union with one member for each kind:

```
BetaManagedAgentsDeploymentInitialEventParams =
  BetaManagedAgentsUserMessageEventParams
  or BetaManagedAgentsUserDefineOutcomeEventParams
  or BetaManagedAgentsSystemMessageEventParams
```

A user message is one option of the three, and both types support the same set of events.